**Prompt caching savings across measured workloads**

Prompt caching saves different amounts depending on how many turns a task takes, since shorter loops re-read less. Anthropic priced recorded token counts with and without the cache discount, each model at default effort. Without caching, average token cost per task was 1.7 times as high for Claude Haiku 5.5 on a Claude Managed Agents task set with short sessions. On SWE-bench Pro it was 3.3 times for Claude Opus 5.5 and 3.1 times for Claude Sonnet 5.5. A small Claude Sonnet 5.5 agent that triages bug reports reached 7.3 times.